A `manual` marketplace is the only kind whose Plugins accept uploads through Create Plugin Version (`POST /v1/organizations/plugins/{plugin_id}/versions`) in the Claude Plugins API. A Plugin that is synchronized from a repository does not take uploads, because its versions come from the repository. The Plugins API is offered to Claude Enterprise organizations only, not to Claude Console organizations or to those with HIPAA readiness enabled.